**Remote Code sessions in third-party Claude Desktop deployments: retention, host programs and sign-in**

Code sessions in Claude Desktop can run on an SSH host or in WSL as well as locally. Version v18.19841.1 (2026-12-01) changed several rules for these sessions in third-party (3P) deployments.

*Retention.* The `codeSessionRetentionDays` setting defines the retention period for Code sessions. The release added `codeSessionRetentionIncludeSshAndWsl`, which was off by default. Once on, it deleted idle SSH and WSL sessions from the computer 7 days past the `codeSessionRetentionDays` period, or usually 37 days if work was waiting or might still be running. The deletion had no undo, and it could end Claude Code on SSH hosts.

Retention also gained an exception. When a Code session's conversation history could not be cleaned up, the app kept the session past its retention period. It tried again about a day later, or sooner if the app restarted.

*Programs on the host.* The new beta setting `sshHostProgramsPreinstalled`, set by device management, covered the programs that the app would install on a Linux SSH host. With it, the app ran those programs only from a root-owned folder that the administrator filled. Each release required the hosts to be filled before devices updated, and otherwise the devices could not connect.

*Sign-in.* For sign-ins that cannot renew themselves, the notice at the bottom of the window began to stay until the user signed in. A turn on an SSH host or in WSL could wait up to four minutes for an identity provider sign-in. Work left running on SSH hosts reconnected after the user signed in at launch.